The Theming row of the `build-mcp-app` skill's directory checklist (`mcp-server-dev` plugin) asks three things of an MCP app widget before submission to the Claude connector directory. The page background must be transparent:

```css
html, body { background: transparent }
```

The document must declare both color schemes:

```html
<meta name="color-scheme" content="light dark">
```

The widget must also adopt the host's CSS tokens, which it does via `applyHostStyleVariables`.